A `compaction` block holds the summary written by threshold compaction (beta) in the Claude Messages API. The client appends the response, including that block, to its messages before the next request. The API then automatically drops every content block that comes before the `compaction` block and continues the conversation from the summary. In Python:

```python
messages.append({"role": "assistant", "content": response.content})
```